**Q: A teammate says the 24-hour schema caching only concerns structured JSON responses, and that strict tools on the Claude API follow separate retention rules. True?**

Your teammate is mistaken. Strict tool use, turned on by setting `strict: true` on a tool, runs through the same grammar pipeline as structured outputs, the feature that makes a response follow a JSON schema. The zero data retention (ZDR) terms for structured outputs therefore cover it too.

Those terms are qualified eligibility. Restrictions apply to Covered Models. Prompts and Claude's outputs are not stored. Only the JSON schema is cached, and it stays cached for up to 24 hours since last use. A strict tool and a schema-constrained response fall under one and the same set of ZDR terms.